Claude Code continuing to work on a developer's computer doesn't show that the organization's HIPAA settings are active, since Claude Code stays usable on ineligible connections without applying them. One combination qualifies: a sign-in with a Claude Enterprise account together with a direct connection from Claude Code to the Claude API. Sessions that meet both requirements are the only ones where the HIPAA configuration takes effect.